Ruby developers can hand Claude Platform on AWS its two required values, region and workspace ID, in either of two ways. After `gem install anthropic aws-sdk-core`, one option is to export `AWS_REGION` and `ANTHROPIC_AWS_WORKSPACE_ID` and pass nothing. The other is to pass both explicitly:

```ruby
# values from the environment
Anthropic::AWSClient.new

# values as arguments
Anthropic::AWSClient.new(aws_region: "...", workspace_id: "...")
```

Capitalization matters here. The class is `Anthropic::AWSClient`, and the mixed-case `AwsClient` fails with a `NameError`.